To keep separate configurations, versions or rate limits for Claude on Microsoft Foundry, create deployments with different names in the Foundry portal. A deployment of Claude Opus 5.6 left at its default is called `claude-opus-5-6`, the same as its model ID, while a customized one might be called `my-claude-deployment`. Whichever deployment name you chose is the value that belongs in the `model` parameter of your API requests.